**Some of my Claude Code retry events have a `no_response` object and others don't. What does it mean?**

`no_response` is an optional part of the `system/api_retry` event, which Claude Code emits in `claude -p` `stream-json` output before retrying a failed API request. It is present only when the failed attempt got no response headers in time, so retries with other causes leave it out.

Inside the object are two values. `waited_ms` is how long the failed attempt waited, and `retry_wait_ms` is how long the retry will wait. Check that the object exists before reading either value. It requires Claude Code v2.1.261 or later, so on an earlier version its absence tells you nothing about why the attempt failed.